"Fallback model" names a model that can take over a Claude API request after a refusal. Using one involves two separate lookups. The first concerns eligibility: which models can take over the refused request. The second concerns the request: what to change in it when one of those models does take over. Anthropic's reference on fallback models for Claude Platform covers both lookups.